**`AssistantMessage` in the Claude Agent SDK**

`AssistantMessage` is the object that the Claude Agent SDK (Python and TypeScript) yields for Claude's output during the evaluate step of the agent loop. In that step Claude looks at the current state and may respond with text, request one or more tool calls, or do both. The SDK yields one `AssistantMessage` per content block, where a content block is a piece of the response such as a text block or a tool call request.